**Pull request comments: a warehouse agent in the Java SDK**

The change under review defines an agent on Claude Managed Agents (beta) in a cloud environment, using the Java SDK. The agent checks stock levels and can cancel supplier shipments. The reviewer left four comments.

**1. Toolset.** "Please set `defaultConfig.enabled` to `false` on the agent toolset, then turn on only the tools this agent uses. That shrinks what the agent can do. The companion control is `permissionPolicy` on each remaining tool, which covers approval of risky actions."

**2. Cancelling shipments.** "`auto` is the recommended policy for most tools, and it suits the stock check. Cancellation happens outside the sandbox and we can't undo it, which is one of the two cases for `always_ask`. The second case is a tool that shouldn't run merely because relayed end-user text asked for it."

**3. Supplier key.** "The environment already has `networking.type` at `limited`, but the environment variable credential in the vault has its own `networking` setting. Make that `limited` too, and list only the hosts the supplier key is for. The environment's list holds only the hosts the agent needs. Use `injectionLocation` to keep the key in request headers only."

**4. Field names in the description.** "Your summary mixes spellings, so here is the mapping."

| Base name | Java, PHP | C#, Go |
| --- | --- | --- |
| `injection_location` | `injectionLocation` | `InjectionLocation` |
| `allowed_domains` | `allowedDomains` | `AllowedDomains` |
| `permission_policy` | `permissionPolicy` | `PermissionPolicy` |
| `default_config.enabled` | `defaultConfig.enabled` | `DefaultConfig.Enabled` |

"C# and Go also capitalize `Networking` and `Budget`."